Where a workload runs suggests where its SigV4 credentials for Claude Platform on AWS can come from. On EC2 there is the instance metadata service (IMDS), and on ECS there are container credentials. IRSA and GitHub Actions use web identity, set through `AWS_ROLE_ARN` and `AWS_WEB_IDENTITY_TOKEN_FILE`. Running

```bash
aws sts get-caller-identity
```

shows whether the configured credentials are working. All three sources are part of the AWS default credential provider chain, and the one you configure should be supported by the SDK.